Ticket routing with Claude, the practice of classifying customer support tickets through the Claude API, has four prerequisites. The Anthropic SDK must be installed. A credential for the Claude API must be available. The developer needs access to the existing support ticketing system and should be familiar with how it works. Finally, the project needs a sample set of historical support tickets, which serve as test material for the classifier.